Wanting his team held to the precise model versions on their list, a staff engineer adds a strict-matching option to the repository's `.claude/settings.json`. Claude Code shows a warning and newer versions stay selectable.

The key, `availableModelsMatch`, works only in managed settings, the ones an organization deploys. Claude Code ignores it, with a warning, in user, project and local settings and in `--settings`. It also requires v2.1.283 or later.

It decides how entries in the `availableModels` allowlist match model IDs. With `"prefix"`, the default, an ID entry permits its version plus any ID that extends it with another segment. With `"exact"`, only the named version passes. An administrator would deploy:

```json
{
  "availableModels": ["claude-opus-5"],
  "availableModelsMatch": "exact"
}
```

Here Opus 5 is permitted and `claude-opus-5-5` is not.